**Note: where prompts appear in "Claude with Google Cloud's Vertex AI"**

The word "prompt" appears in several parts of the Claude Academy course "Claude with Google Cloud's Vertex AI", and the lessons differ in subject. The course's modules are Accessing Claude with the API, Prompt evaluation, Prompt engineering techniques, Tool use with Claude, Retrieval Augmented Generation, Features of Claude, Model Context Protocol, Agents and workflows, and a Final assessment. This note looks at three of them.

Prompt evaluation, the second module, is about testing. A learner sees a typical eval (evaluation) workflow, learns about generating test datasets and running the eval, and then studies model based grading and code based grading.

Prompt engineering techniques, the third module, is about writing. After an introductory lesson, it teaches being clear and direct, being specific, giving a prompt structure with XML tags, and providing examples.

Model Context Protocol (MCP), the seventh module, treats prompts as one topic within the protocol. Its two prompt lessons, "Defining prompts" and "Prompts in the client", come late in the module. Ahead of them are lessons on MCP clients, defining tools with MCP, the server inspector, implementing a client, defining resources and accessing resources.

A learner who wants to grade a prompt's results should therefore open Prompt evaluation. Someone rewording a prompt belongs in Prompt engineering techniques, and someone defining prompts for use in an MCP client needs the Model Context Protocol module.